Losing a tool call to a server denial doesn't end a subagent's work in a Claude Managed Agents (beta) multiagent session. The subagent gets an error tool result and keeps running. Meanwhile the session-level event stream, called the primary thread, stays silent about it, because the server cross-posts nothing for the denied call. A client that wants a record of such denials has to read that subagent's own thread stream. This is how denials behave under the permission policy named `auto`.